# Decision guide: choosing a prompting technique for Text to SQL with Claude

A basic Text to SQL prompt gives Claude instructions, the user's question and the database schema. The Claude Cookbook guide "Text to SQL with Claude" (September 23, 2024; Python, with the model set to `claude-sonnet-5-5`) describes three ways to build on that base. Each addresses a different need.

**You want steadier, more accurate SQL.** Use few-shot learning, which adds sample natural language questions paired with their SQL to the prompt. The pairs show how a response should be structured, and this can improve accuracy and consistency, with more complex queries benefiting especially.

**Claude needs more context about the data itself.** Consider pasting a few real rows into the prompt. They go in addition to the schema and do not replace it. The guide presents this as an idea to explore, one that may give Claude a better sense of the data's structure and content.

**The question takes several operations or close attention to the schema.** Use chain-of-thought prompting, which encourages Claude to split a hard problem into steps. It can help with requests where multiple operations have to be combined or where the database schema needs careful consideration.

Choosing chain-of-thought changes the shape of the reply. The few-shot prompt asks for SQL only, whereas the prompt from `generate_prompt_with_cot(schema, query)` finishes with two instructions:

```text
Within <thought_process> tags, explain your thought process for creating the SQL query.
Then, within <sql> tags, provide your output SQL query.
```

The reply therefore has two separately tagged parts, the reasoning first and the query second.

The techniques can be combined. The guide's chain-of-thought prompt still contains examples, with a written thought process added to each question/SQL pair.